**Q: I saw DocSend listed in the Claude marketplace. What does it actually do once I add it?**

The DocSend connector links Dropbox DocSend to Claude so that you can run document work through conversation. According to its marketplace listing, it lets you manage document workflows and data rooms, analyze how recipients engage with what you share, and take action using natural language. A data room here means a collection of deal documents shared with outside parties under controlled access. In practice, you describe what you want in ordinary sentences, such as asking which buyers looked at a set of files, and Claude carries it out through the connector's tools. The listing names four workflow areas it supports: M&A and due diligence, fundraising, sales, and financial services.